**Experiment plan: testing two prompt additions on our own Claude Fable 5.2 tickets**

We will run past tickets with and without each addition, using Anthropic's reported results as reference points.

**Arm A: persistence text.** This is Anthropic's system prompt text headed "# Finishing work", which opens with the line below.

```text
Please avoid stopping while you still owe work the user asked for. Be persistent and do not stop unless needed.
```

Reference: Anthropic replayed recorded sessions from an agentic coding product at `medium` effort using a version of the text. Sessions that ended with continuable, unfinished work dropped by about half, and output tokens grew about 30 percent.

Measurement: tag each final message by ending type. In that replay the text removed most endings where Claude Fable 5.2 asks permission or offers to continue. It did not remove endings where the model lists what remains and then stops, so those get their own count.

**Arm B: ownership sentence.**

```text
You are the owner and long-term maintainer of this codebase, and its design is up to you.
```

Reference: on small coding tasks, Claude Fable 5.2 consolidated duplicated code in about 75 percent of runs with the sentence, against under 10 percent without it. Output tokens rose about 70 to 80 percent.

Measurement: record consolidation, token use and unrequested changes. In Anthropic's testing many of the unrequested changes were new tests and documentation, and some runs changed how an existing feature behaves.

**Grading rule for Arm B.** Graders read the reported diff alongside the closing pull request summary. A summary from Claude Fable 5.2 often left out small changes, so counts taken from summaries alone would be too low.